Mei maintains an open-source charting library and likes short, uniform commit messages. When she works with Claude Code on the web or through Remote Control, her commits and pull requests carry a link back to the claude.ai session, and she would rather leave that line out.

The setting she needs is `attribution.sessionUrl`, added in Claude Code 2.1.183. Its purpose is to omit the claude.ai session link from commits and PRs. It applies to web sessions and Remote Control sessions, the two kinds Mei uses, and it covers both places where the link shows up, so one setting handles her commit messages and her pull requests. Since the setting first appeared in 2.1.183, she should confirm that she is running that version of Claude Code or a later one before relying on it.